`b.Content.ReturnCode` and `b.Content.Stderr` hold the exit code and the error stream of code that Claude ran, and they are what an Anthropic Go SDK program reports when the result is encrypted. That state shows up on a `CodeExecutionToolResultBlock` whose `b.Content.Type` equals `"encrypted_code_execution_result"`. Such a result has no readable stdout, so `b.Content.Stdout` is left out of the log line.

```go
case anthropic.CodeExecutionToolResultBlock:
    if b.Content.Type == "encrypted_code_execution_result" {
        fmt.Println("encrypted output, exit:", b.Content.ReturnCode, "stderr:", b.Content.Stderr)
    }
```